Once a Claude Managed Agents agent declares a Model Context Protocol server, its tools reach the agent through a separate entry in `tools`. The two are linked by name: a server declared as `"my-tools"` is referenced by that same string. The linking entry has type `mcp_toolset` and the key `mcp_server_name`, and the list may hold `agent_toolset_20260401` too. This Python example shows the link.

```python
name = "my-tools"
agent = client.beta.agents.create(
    name="MCP Agent",
    model="claude-opus-5-6",
    mcp_servers=[{"type": "url", "name": name, "url": "https://my-mcp-server.example.com/sse"}],
    tools=[{"type": "mcp_toolset", "mcp_server_name": name}],
)
```